**Q: New tool, conversation already running, model runs the prefix check. How?**

Add the tool in a message, using Claude's add, remove, or turn off tools feature. It is in beta, so confirm that your platform supports sending such changes in `messages`.

Don't append the definition to the `tools` parameter. On Claude models that run the prefix check, a request that edits `tools` mid-conversation can fail with a 400 error, and waiting until after a compaction doesn't avoid it. Editing `tools` also invalidates the prompt cache: tools come first in the cached prefix, so a change there invalidates the system prompt and messages that follow.